Maren owns the Claude account for a 40-person architecture firm on a Team plan. A partner asks her who controls which staff can hand Claude multi-step tasks, whether those tasks run on office laptops, and what Claude has to ask before acting. On Team and Enterprise plans, all three decisions about Cowork belong to owners: who can use it, where its tasks run, and which actions need approval.

Before changing anything, Maren checks what her members see. If **Chat** and **Cowork** still appear as separate options, the legacy Cowork admin settings are the ones that apply to her firm. If the organization has **Chat and Cowork unified** turned on, she would follow the setup article for the new unified Claude experience instead, which has one version for Team organizations and another for Enterprise organizations.